**How to submit someone else's work to Claude for Legal**

Contributors to Anthropic's Claude for Legal project sign the Individual Contributor License Agreement v2.2 (CLA.md in the anthropics/claude-for-legal GitHub repository). In section 5 of that agreement, you represent that each of your Contributions, meaning the original works of authorship you intentionally submit, is your own original creation. Section 7, Third-Party Work, provides a route for material that you did not create. To use it:

1. **Keep it apart.** Send the work to Anthropic, PBC separately from any Contribution.
2. **Say where it came from.** Give the complete details of the work's origin.
3. **Disclose restrictions.** Identify the complete details of any license or other restriction of which you are personally aware. The agreement gives related patents, trademarks, and license agreements as examples, and the list is not exhaustive.
4. **Label it.** Mark the work conspicuously with this wording, in which the brackets stand for the third party's name:

```
Submitted on behalf of a third-party: [named here]
```

One further obligation applies to anyone who has signed. Section 8 (Notification) commits you to telling Anthropic, PBC about any facts or circumstances you become aware of that would make the agreement's representations inaccurate in any respect. Suppose you submitted a file as your own Contribution and later learned that part of it was written by someone else. Your representation of original creation would then be inaccurate, and section 8 has you notify the company.